In HTTP requests to Claude Platform, `anthropic-user-profile-id` is the header that holds the ID of a user profile. When one approved profile covers your whole application for Enterprise Frontier Safeguards (EFS), that profile's ID goes in this header on every request, and the requests travel through the workspace with EFS on.

```
anthropic-user-profile-id: <user profile ID>
```

The single-profile setup applies when you answered No to the question about your end users and you hold the key and bucket.